**Q: How does the create-viz template tidy up a chart and write it to disk?**

A: The end of the Python template in the create-viz skill, from Anthropic's Data Analyst plugin, handles both. Under a comment reading "Remove chart junk," it hides the top and right spines, which are the border lines around a matplotlib plot area. It then calls `plt.tight_layout()` and saves a PNG at `dpi=150` with `bbox_inches='tight'` before showing the figure:

```python
# Remove chart junk
ax.spines['top'].set_visible(False)
ax.spines['right'].set_visible(False)

plt.tight_layout()
plt.savefig('chart_name.png', dpi=150, bbox_inches='tight')
plt.show()
```

The name `chart_name.png` is what the template shows; the skill's final step asks for a descriptive file name.